A developer at a subscription meal service holds quarterly records as Python dictionaries with many fields. He has been pasting numbers into his prompt by hand whenever he wants Claude to build a spreadsheet, and only five fields matter.

Anthropic's Excel Skill (`xlsx`) can work from structured data placed in the prompt. The Claude Cookbook notebook "Claude Skills for financial applications" (October 15, 2025; Anthropic Python SDK 2.0.0 or later) embeds the data with `json.dumps(..., indent=2)` inside an f-string and filters each record to the needed fields:

```python
excel_pipeline_prompt = f"""
Create a table with these quarterly metrics for 2024:
{
    json.dumps(
        [
            {
                k: v
                for k, v in q.items()
                if k in ["quarter", "revenue", "gross_margin", "customer_count", "churn_rate"]
            }
            for q in quarterly_metrics["quarters"]
        ],
        indent=2,
    )
}
"""
```

Here `quarterly_metrics["quarters"]` is the list of quarterly records. He sends the prompt with `[{"type": "anthropic", "skill_id": "xlsx", "version": "latest"}]`.